A developer who wants to hand Claude a list of prompts in one submission and collect the answers after processing is looking for batch processing. In TypeScript or JavaScript, the Anthropic TypeScript SDK groups that feature in a single namespace nested under messages: `client.messages.batches`. Submission goes through `client.messages.batches.create()`, which accepts the array of requests. Retrieval goes through `client.messages.batches.results()`, which takes the batch's `id` and is meant for a Message Batch that has finished processing, shown by `processing_status === 'ended'`.